A subscription can fail silently in a Zoom Video SDK app on Windows, and checking the return value exposes it:

```cpp
ZoomVideoSDKErrors err = canvas->subscribeWithView(hwnd, ...);
if (err != ZoomVideoSDKErrors_Success) {
    std::cout << "Subscribe failed: " << err << std::endl;
}
```

Two other faults produce the same symptom. The camera may never have been started, which `sdk->getVideoHelper()->startVideo()` corrects, or the HWND window handle may be wrong, so it should be valid and made visible with `ShowWindow(hwnd, SW_SHOW)`. Claude's Zoom plugin lists all three in its Windows troubleshooting guide under the issue "Video shows black screen".